**My understanding is that the Anthropic Terraform project's CLA also applies to patches I send later, and that Anthropic promises something back. Have I got that right?**

You have. The Individual Contributor License Agreement (CLA) v2.2 for the Anthropic Terraform project applies to your contributions "present and future" that you submit to Anthropic, PBC. In return, Anthropic commits not to use those contributions in a way that is contrary to the public benefit, or in a way that is inconsistent with its bylaws. The bylaws that count are the ones in effect at the time of the contribution.